**When Compose restarts the MCP tunnel proxy, do I have to bounce the tunnel client by hand?**

Not with the Claude Enterprise reference Compose file. The `depends_on` entry of `tunnel-client` has Compose restart the client together with `mcp-proxy`, and stop the client first on shutdown. These are the relevant keys of the service:

```yaml
    command: ["connect", "--config=/etc/tunnel-client/config.yaml"]
    environment:
      TUNNEL_ID: ${TUNNEL_ID:?}
    depends_on:
      mcp-proxy: {condition: service_started, restart: true}
    volumes:
      - {type: bind, source: ./config/tunnel-client.yaml, target: /etc/tunnel-client/config.yaml, read_only: true, bind: {create_host_path: false}}
      - {type: bind, source: ./data/connect-token, target: /etc/tunnel-client/connect-token, read_only: true, bind: {create_host_path: false}}
```

The client runs `connect`, gets `TUNNEL_ID` through its environment, and sees two host files, both read-only: its config and the connect token.